Suppose a SPIRE Server has one URL in its `jwt_issuer` setting while a different URL is registered with Anthropic as the federation issuer. Such a mismatch is the most common SPIRE-side reason that a SPIFFE workload's token exchange for the Claude API fails. The caller may see just an opaque `401` `authentication_error` reading `Authentication failed`. The actual deny reason is listed in the Claude Console on the authentication history page, `platform.claude.com/keys/workload-identity?tab=history`.